The **Claude's connectors** tab in Claude Tag's organization settings gives broad reach to the first credential added for a service: that credential is on in every workspace and channel as soon as it is saved. This holds for Amplitude. On the **Sign in to Amplitude as Claude** route, the connector is saved when the sign-in completes, so an admin who wants narrower reach should work out where the connector applies before signing in.